After adding an MCP server to a Claude Code plugin, you can check that it loaded by looking for its prefixed name, which has the form `plugin:<plugin>:<server>`. For a `db` server in `my-plugin`, the entry to find is `plugin:my-plugin:db`, not plain `db`. The place to look is the output of `/mcp`, run once the plugin is loaded.